An SDK refuses to start in a Claude Managed Agents (beta) sandbox, complaining that its key is malformed. What it inspected was an opaque placeholder, because the true value is added only once the request exits the sandbox. Signing clients fail for the same reason: a scheme such as AWS SigV4 calculates its signature from the placeholder and the result is invalid. Only clients that pass the secret along unchanged, in a request part enabled by `injection_location`, are a match for the `environment_variable` vault credential type.